A parking-app team's audit comes back almost clean: every credential on Claude's route to the garage-occupancy server is accounted for. Calls still fail, though, because the team's own signing authority was revoked, and a connect token was pasted into a public chat. The engineer wants to fix the outage before anything else.

The order is set by the Claude Enterprise MCP tunnel check. With no unknown certificate or token, the case that applies is a revoked certificate authority (CA) of your own, and calls fail until that CA is replaced. Because a connect token leaked, the Owner first has new connect tokens deployed. Only then does the Owner ask the engineer to follow the steps titled "If the CA was revoked." Without a leaked connect token, the Owner goes straight to that request. A CA whose key could be exposed is never added back as a shortcut.